Component naming, data fixtures, interaction conventions and a standard wrapper page for prototypes can all be saved in Claude Cowork so later builds follow them. The right moment is after a build is good enough to show a test participant. At that point, tell Cowork: "Make what we've done in this task so far into a skill, or edit the /design-handoff skill with my feedback." A few minutes of conversation turns the Design plugin's generic `/design-handoff` skill into the team's own version.